Three teams at a mobile game studio want different things from automated review. The engine team wants one look when work is ready, the payments team wants every update checked, and the tools team wants feedback only on request.

Claude Code Review handles this per repository through the **Review runs** setting, which decides how many reviews a pull request gets:

- **Once after PR creation** runs a review when the pull request is opened, reopened, or marked ready for review. This suits the engine team.
- **After every push** runs on each push, which multiplies cost by the number of pushes. The payments team gets its coverage at that price.
- **Manual (@claude review)** runs no reviews on open or push, which fits the tools team.

Automatic reviews skip drafts and pull requests from forks, and comment commands can change these counts.